A climbing-gym membership app installed its record checker months ago and never updated it. One morning the output says the proofs for hundreds of recent events no longer match, and the developer suspects someone rewrote history. An outdated binary can produce the same symptom. The checker is `axt-verify`, Anthropic's open-source verifier for the Access Transparency transparency log (beta), an append-only signed record of those events. Each event is stored as a leaf, and leaves carry a format version. A release that cannot rebuild a particular leaf version exits with status `1` for every event whose leaf uses it, reporting that the inclusion proof does not reproduce the signed root hash. Running a release that rebuilds that version makes those failures disappear. If the newest release is already installed, or upgrading does not clear them, treat the result as a security finding.